# Worked example: answering a parts question through Motherboard

A technician on a team that maintains a robotic fleet has connected Motherboard, the team's service knowledge platform, to Claude. She wants to know which parts go into a particular assembly, how many of each, and what the service manual says about it.

**The first question: composition.** The Motherboard connector lets Claude search equipment, parts and assemblies, along with service tickets, and follow the links between records. Working out which parts belong to an assembly, and the count of each, is one of the relationships it can trace.

**The second question: the manual.** Claude can read the exact page of a service manual or source document, including the image of that page. The company's SOPs (standard operating procedures) are readable in the same way.

**Checking the answer.** According to the connector's listing, every answer can cite the precise record, SOP or document page it came from and link back to Motherboard, so the technician can open the cited item herself.

**The tools behind this.** The connector exposes twelve tools in total:

- count_linked
- describe
- get_motherboard_guide
- get_object
- list_objects
- query_ontology
- read_cited_page
- read_sop
- read_source_page
- search_objects
- search_service_knowledge
- traverse_link